Amazon Bedrock users who want to retire a custom agent loop have an extra step: reading the Bedrock-specific guidance first, because portions of the usual migration instructions don't hold on that platform as written. The managed agent feature itself is in beta on Bedrock, just as it is on Claude Models on Google Cloud (Anthropic managed), Claude Platform on AWS, and the Claude API. Its name is Claude Managed Agents, and its beta header is `managed-agents-2026-04-01`.